chat-and-offers is a skill in the Eno.vn plugin for Claude Code. It reads and answers a person's conversations with buyers and sellers on eno.vn, a marketplace in Vietnam, and it can make, counter or decline offers in VND. Its description says to use it in cases such as when someone asks what is waiting in their chats or wants a reply sent.